**What does the vector query look like in the Atlas cookbook for Claude Managed Agents? Mainly curious about numCandidates and filtering.**

The Python function `build_vector_pipeline` returns a `$vectorSearch` stage and then a `$project` stage. The first one is:

```python
{
    "$vectorSearch": {
        "index": vector_index,
        "path": "embedding",
        "queryVector": qvec,
        "numCandidates": candidates or max(50, limit * 10),
        "limit": limit,
        "filter": {"status": {"$in": list(status_in)}},
    }
}
```

`qvec` is the query vector, compared against each document's `embedding` field. If you don't pass `candidates`, `numCandidates` is ten times `limit` with a floor of 50, so `limit=3` gives 50 and `limit=10` gives 100. The filter applies to the `status` field, and `status_in` defaults to `DECIDED_STATUSES`, which restricts results to cases that have already been decided.